**`cache_creation_input_tokens` and `cache_read_input_tokens` across two four-breakpoint requests**

`cache_creation_input_tokens` counts tokens written to Claude's prompt cache, and `cache_read_input_tokens` counts tokens read from it. With four `cache_control` breakpoints in a Messages API request, they develop as follows.

| Request | `cache_creation_input_tokens` | `cache_read_input_tokens` |
|---|---|---|
| First | Tools, instructions, RAG documents and conversation history | 0 |
| Later, adding only a user message with the fourth breakpoint moved onto it | The new user message and the previous assistant turn | All previously cached tokens |